Which should guide the fix for a Claude Tag API failure, the HTTP status or something more specific? The status is the fallback. If one status has several possible causes, the standard Claude API error body may narrow it down through `error.details.error_code`, and that code is what you look up. Before either step, anyone calling this beta (Claude Enterprise only) through the `ant` CLI or an SDK should install the newest version of that tool.